**Two linked customers, neither with any credit. One returns a 403, the other a 402. Why the difference?**

The codes reflect whether billing has been set up. Linked billing on the Claude API (part of Claude Platform OAuth, in beta) allows a new organization to link to your app before its billing exists. Requests billed to it in that state get 403 `user_profile_not_billable`. An organization whose billing is set up but holds no credit gets 402 `linked_organization_spend_limit_reached`.

Both customers can buy credits on their Billing page at platform.claude.com/spending/billing, after which you send the request again. Purchases can take some time to apply. If either error comes back soon after one, try again later.